The request body of `POST /v1/organizations/plugins/{plugin_id}/versions` in the Claude Enterprise Plugins API matches the one used to create a plugin: `files[]` and `release_notes`, under identical upload requirements. One extra rule applies to versions, namely that the manifest's `name` has to equal the `name` of the plugin receiving it. Breaking that rule or any upload requirement yields `400`. A body larger than 200 MB yields `413`.